Omar runs unattended jobs with Claude Code on Amazon Bedrock. He had set a five-minute limit so that stalled replies get cut off, yet some replies now hang on past it. His stream parser has also begun to see an unfamiliar event type.

Both symptoms trace to Claude Code 2.1.359 (January 5, 2027). That release changed `CLAUDE_STREAM_IDLE_TIMEOUT_MS=300000` on Amazon Bedrock: to cut a reply at 5 minutes while it is still getting keep-alive pings, `CLAUDE_ENABLE_BYTE_WATCHDOG=0` must be set as well. Omar sets both:

```
export CLAUDE_STREAM_IDLE_TIMEOUT_MS=300000
export CLAUDE_ENABLE_BYTE_WATCHDOG=0
```

The unfamiliar events are `ping` keep-alive events. The same release made the `--include-partial-messages` flag include them on Amazon Bedrock. They are safe to ignore, so he tells his parser to skip `ping` and carry on.